**Q: Why did Spotify pick Claude Code for fleet-wide migrations, and what made it fit their existing setup?**

Anthropic's case study says Spotify's team selected Claude Code because it proved easy to prompt, effective at navigating codebases and straightforward to integrate with existing infrastructure. The architecture suited Spotify's focus on automated background coding over interactive development, which removed the need for custom user interfaces. Claude Code's hooks system allowed extensive customization by enabling deterministic actions before and after the agent runs, and those pre- and post-agent actions integrated with Spotify's existing workflows. Throughout the process, Spotify's engineering team collaborated with Anthropic's Applied AI team on best practices.